**We're reallocating floors between departments. What does "stack planning" in Robin (Workplace) give us through Claude?**

Stack planning shows how a building's desks divide across floors and departments. In the Robin (Workplace) integration for Claude, you can save stack plans with alternative options, which lets you keep more than one proposed arrangement, and you can compare proposed allocations against floor capacity. The feature also includes a visual stack-plan panel. Access is limited: stack planning is for workplace teams that have Robin's planning permissions, so a team needs those permissions in Robin before it can use the feature.